**Eval for our Claude app is too pricey to run every round. Is deleting cases the only fix, and if so, which ones?**

You have three levers, and only one removes cases. You can move the judge (the model that grades outputs) to a cheaper model, cache more aggressively, or trim the set to its top K most discriminating cases.

For trimming, rank cases by the signal they showed in the pilot run:

- score variance across repetitions of the same case
- distance from the median
- judge disagreement

Keep the K highest-ranked cases. Cases that always pass or always fail tell you nothing from one round to the next, so they are the ones to let go.